A known issue article, in the `/kb-article` skill of Anthropic's customer-support plugin (knowledge-work-plugins repository), documents a known bug or limitation together with a workaround. It opens with Status, Affected and Last updated fields, then has Symptoms, Workaround, Fix Timeline and dated Updates sections:

```
# [Known Issue]: [Brief description]

**Status:** [Investigating / Workaround Available / Fix In Progress / Resolved]
**Affected:** [Who/what is affected]
**Last updated:** [Date]

## Symptoms
[What users experience]

## Workaround
[Steps to work around the issue, or "No workaround available"]

## Fix Timeline
[Expected fix date or current status]

## Updates
- [Date]: [Update]
```